A subtitle-translation service must send its Claude traffic through a proxy, so a developer builds a bare `httpx2.Client` with the proxy address and plans to hand it to the SDK.

The `http_client` argument of the Anthropic Python SDK client is the right place, but a raw `httpx2.Client` is the wrong object. The SDK provides `DefaultHttpxClient` and its async counterpart `DefaultAsyncHttpxClient`, and using them preserves the SDK's default timeouts and connection limits:

```python
from anthropic import Anthropic, DefaultHttpxClient

client = Anthropic(
    http_client=DefaultHttpxClient(proxy="http://my.test.proxy.example.com"),
)
```

One substitution is ruled out entirely: a client from the `httpx` package must never be passed. Since version 1.0, `anthropic` is built on `httpx2`, not `httpx`, and an object from the `httpx` package, such as `httpx.Client`, is rejected or fails at request time.